**Timeline: What Happens When in Anthropic's FDE Agent Playbook**

This sequence follows a use case through the early and middle stages of the process that Anthropic's forward deployed engineering (FDE) team described on December 7, 2026.

**End of prioritization.** The use case faces two checkpoints, one for whether it is agent-shaped and one for whether it is ready to build. Passing the first but not the second sends it to Delay with a short list of needed changes. Passing both earns a dedicated team and entry to Phase 2.

**Day one.** Access requests, environment provisioning, and security and architecture reviews should begin at once. The FDE team reports that most schedule risk lies in the readiness checklist, and these items often wait on other teams and can take longer than the build.

**Phase 2, Discover and design.** The team discovers the use case (Step 02) and designs the agent architecture (03), the agent platform (04), and the acceptance criteria (05). Discovery and design proceed together, each sharpening the other.

**Before the build.** The acceptance criteria are agreed in writing with the teams that will sign off.

**Phase 3, Build, evaluate, and prove it in production.** Five steps typically start in this order: build a prototype, create the evals that define what good looks like, hillclimb (refine) the agent against them, set up production, and run production shadow mode alongside the team doing the work today. They overlap, as evals and hillclimbing continue through shadow mode.

**After real experiments, before production testing.** Quality targets are adjusted using results from real data and then locked, because a shifting bar commonly delays go-live.

**After go-live.** The team can keep improving the agent, since the agreed bar is a gate rather than a ceiling.